**Q: I'm writing a function that turns Zoom Meeting SDK error codes into readable log messages for my Windows app. Which codes should it cover?**

Many SDK calls return an `SDKError`, and the Meeting SDK Windows reference in the Zoom plugin (Anthropic's knowledge-work-plugins repository) lists twelve values:

- `SDKERR_SUCCESS`: success
- `SDKERR_INVALID_PARAMETER`: invalid parameter
- `SDKERR_UNINITIALIZE`: SDK not initialized
- `SDKERR_UNAUTHENTICATION`: not authenticated
- `SDKERR_NO_PERMISSION`: no permission
- `SDKERR_NO_AUDIODEVICE_ISFOUND`: no audio device
- `SDKERR_NO_VIDEODEVICE_ISFOUND`: no video device
- `SDKERR_INTERNAL_ERROR`: internal error
- `SDKERR_SERVICE_FAILED`: service failed
- `SDKERR_MEMORY_FAILED`: memory allocation failed
- `SDKERR_TOO_FREQUENT_CALL`: API called too frequently
- `SDKERR_WRONG_USAGE`: wrong API usage

Copy the spellings exactly, since the names are `SDKERR_UNINITIALIZE` and `SDKERR_UNAUTHENTICATION`, and the two device codes end in `_ISFOUND` even though they mean no device is present.